**Leading characters that turn spreadsheet text into a formula**

When a spreadsheet cell opens with `=`, `+`, `-`, `@`, a tab or a line break, it gets read as a formula or disrupts the row layout. That matters for text supplied by counterparties, such as party names, contract quotes, CLM exports and registered agent data, which Anthropic's claude-for-legal entity-compliance skill regards as controlled by a potential attacker. The skill's answer is its formula injection defense: Claude must neutralize such content prior to writing any cell of CSV, Excel or Sheets output.